A paralegal named Devraj has inherited a case folder in a jumble of formats: an old contract saved as .doc, scanned filings as PDFs, a saved web page, notes in plain text, and a tab-separated export of dates. He wants to know which of these he has to convert before asking Claude for help.

According to Anthropic's Claude product overview page, none of those formats needs converting. The document and text types that Claude can understand are Word documents (.docx, .doc), PDF files (.pdf), plain text (.txt), Markdown (.md), HTML (.html), JSON (.json), CSV (.csv) and TSV (.tsv). Devraj's older .doc file is covered alongside the newer .docx format, the saved web page falls under HTML, and his tab-separated export matches TSV. A comma-separated version of the same export would be covered too, as CSV.